**The `claude_project_document_bulk_deletion_audit_truncated` activity type**

`claude_project_document_bulk_deletion_audit_truncated` is a Claude Compliance API activity type returned by `GET /v1/compliance/activities`. It is recorded when a bulk request to delete documents from a Claude project failed with more documents requested than were individually recorded in the audit log. `claude_project_id` gives the tagged ID of the project that the bulk deletion targeted. `requested_count` is the total number of documents the request asked to delete, and `audited_count` is the number that received an individual audit record.